**`advancedAiEnabled` and `dataSharingEnabledProvider`**

These two fields of `publisherModelConfig` are set together to turn off Google's data retention and data sharing for one Claude model, ahead of enabling Enterprise Frontier Safeguards (EFS, beta) on Google Cloud. The `updateMask` lists both, and the bearer token comes from gcloud. Ask your account team first if you use the Cyber Verification Program.

```bash
curl "https://HOST/v1beta1/projects/PROJECT_ID/locations/LOCATION/publishers/anthropic/models/MODEL:setPublisherModelConfig" \
  -H "Authorization: Bearer $(gcloud auth print-access-token)" \
  -H "content-type: application/json" \
  -d '{
    "publisherModelConfig": {
      "claudeFeatureConfig": {"advancedAiEnabled": false},
      "dataSharingEnabledProvider": "MODEL_PROVIDER_UNSPECIFIED"
    },
    "updateMask": "claudeFeatureConfig.advancedAiEnabled,dataSharingEnabledProvider"
  }'
```